**When a streamed Claude response has several content blocks, how do I know which block a given chunk belongs to?**

Read `index`. In a Claude Messages API stream, each content block arrives as a `content_block_start` event, one or more `content_block_delta` events and a `content_block_stop` event, and all three kinds carry the block's `index`. A text block opens with an empty string, and `text_delta` deltas supply the pieces in their `text` field:

```json
{"type": "content_block_start", "index": 0, "content_block": {"type": "text", "text": ""}}
{"type": "content_block_delta", "index": 0, "delta": {"type": "text_delta", "text": "Hello"}}
{"type": "content_block_delta", "index": 0, "delta": {"type": "text_delta", "text": "!"}}
{"type": "content_block_stop", "index": 0}
```

Appending those pieces in order rebuilds block 0 as "Hello!".